The Vasara plugin for Claude, which searches Lithuanian and EU legal sources, lists several tools for case law. They include `get-court-case-by-case-number`, `search-case-law`, `search-specific-court-case-law` and `search-echr-judgments`. These sit alongside the listing's statement that a user can look up a decision by case number or search by topic.